A consultant named Tomás is trying out a Terraform configuration against a client's Anthropic organization. For a first test he needs only a handful of the client's access groups, and he wonders whether he can cap how many come back.

He can. In the Anthropic Terraform provider, which is in public beta, the `anthropic_rbac_groups` data source lists RBAC Groups and takes one optional argument, `max_items`. It is a Number that sets the maximum number of items to fetch:

```hcl
data "anthropic_rbac_groups" "sample" {
  max_items = 5
}
```

When Tomás later wants the complete list, he can remove the line or set it to 0. With `max_items` unset or 0, the data source fetches all items, so a value of 0 does not produce an empty result.